**Briefing for Administrators: Governing Claude Code Mods**

**Subject.** Mods, introduced by Anthropic on October 1, 2026, are small TypeScript functions that change how Claude Code works.

**Risk.** A mod has the same access to a user's machine as Claude Code itself, and no sandbox contains it. Anthropic says mods should be installed only from trusted sources, with the same care given to any code installed on a computer.

**Control 1: plugin settings.** Because mods ship inside plugins, existing plugin controls apply to them. Admins can allow or block plugin marketplaces. Where this is set depends on the plan:

- On Team and Enterprise plans, an owner sets it in the admin console.
- On Claude API and third-party API plans, admins push managed settings to users' machines.

**Control 2: sec-default.** A built-in mod named `sec-default`, short for "security default", loads first on Team and Enterprise plans and on any machine with managed settings. Its job is to stop user-installed mods from doing risky things, such as overriding the organization's permission deny rules. The source code can be viewed to see what it restricts. Admins may load their own mods first instead, and those who do need to add `sec-default` to their list to keep its restrictions.

**Control 3: mods that a team builds.** Anthropic gave three examples of teams building their own controls and functionality:

- For CI/CD status, a mod can show a pipeline's status in a pane beside the conversation and update it as builds pass or fail.
- As a production safeguard, a mod can require confirmation before any command touches production config.
- For audit logging, a mod that loads first can record every call that every other mod makes.